**What `coordinate`, `start_coordinate` and `region` mean**

`coordinate` and `start_coordinate` are point fields in calls to Claude's computer use tool, and a `zoom` call's `region` has two corner points. With the beta computer toolset in Anthropic's Python and TypeScript SDKs, and a supported model such as `claude-opus-5-6`, each of these is a pixel position in the screenshots that your driver returns. The driver is your subclass of `BetaAbstractComputerToolset20260801`. The SDK does no scaling: the numbers reach your tool methods exactly as they were sent.